**The GitHub Actions example for the MCP Registry is all npm commands. My server isn't an npm package, so I assume I can't use it?**

You can. The example workflows happen to be written for a local server distributed through npm, which is why they include Node.js setup, `npm ci` and `npm publish`. Those steps publish the underlying package. The MCP Registry publishing steps that follow are the same for every package type: install cosign, download and verify the `mcp-publisher` tool, authenticate, and publish.

With the recommended OIDC login, which needs the `id-token: write` job permission, the last two steps are:

```yaml
- name: Authenticate to MCP Registry
  run: ./mcp-publisher login github-oidc

- name: Publish server to MCP Registry
  run: ./mcp-publisher publish
```

The MCP Registry is currently in preview.